**Skipping confirmations for our own GitHub MCP server**

*We trust our GitHub MCP server and want its tools to just run. What does the full create call look like?*

Declare the server in `mcp_servers`, then add an `mcp_toolset` entry whose default permission policy is `always_allow`, meaning calls run without a check. In Claude Managed Agents (beta) with the Python SDK:

```python
agent = client.beta.agents.create(
    name="Dev Assistant",
    model="claude-opus-5-6",
    mcp_servers=[
        {"type": "url", "name": "github", "url": "https://mcp.example.com/github"},
    ],
    tools=[
        {"type": "agent_toolset_20260401"},
        {
            "type": "mcp_toolset",
            "mcp_server_name": "github",
            "default_config": {
                "permission_policy": {"type": "always_allow"},
            },
        },
    ],
)
```

The `mcp_server_name` value has to match the server's `name`. The policy also extends to tools that the server adds later, so use `always_allow` only for a server you trust.